**Our managed settings put cloud credentials in the `env` block for Claude Code. Can I just paste those into the Enterprise Admin Console so nobody has to set anything up?**

No. The console can't set cloud credentials in `env`, so after the move every developer needs credentials of their own. Two cases are exempt: developers who sign in to an Amazon Bedrock proxy through your identity provider, and developers whom Claude Code signs in with in-app Google, Workforce Identity, or Entra ID sign-in.

The **Connection** page, where your provider or gateway is configured, can name an AWS profile, a credentials file, or a helper script. It only points to them, so each one must already exist on the developer's computer.